Can a typo in the system prompt of an existing agent version be fixed inside that same version? With Claude Managed Agents, reached through the beta namespace of the Java SDK, it cannot. The corrected prompt is submitted as an update, and because the update changes the agent, it comes back as a new version, while the version with the typo keeps its contents. An agent is the reusable definition of model, system prompt and tools, and this behavior follows from the agent object being immutable per version.